An engineering manager at a logistics company has two junior developers who can read code well but hesitate when asked to decide how an order rule should work or what to do when a call fails. She wants them to practice those skills on real tasks. The Learning Output Style plugin for Claude Code is aimed at this kind of practice. According to its claude.com marketplace listing, users develop hands-on skills by implementing three kinds of things themselves: business logic, error handling strategies and architectural decisions. The skill is meant to come from doing the implementation rather than receiving it. Her developers would install the plugin and work in Claude Code, and when Claude pauses to request a contribution, they would write that part of the code themselves.